Long agentic jobs, such as coding agents or multistep research pipelines, can run on a lower-cost model that gets strategic guidance from a stronger one partway through a response. A team can build this directly on the Claude API, through Claude Platform on AWS, or through Claude Models on Google Cloud (Anthropic managed). In all three places the capability is still a beta and works with select models only. The feature is called the advisor tool.